An overview of how Zoom Meetings and Zoom Rooms are being used draws on several Dashboard APIs. On the meetings and client side these are Get meeting quality scores, List client meeting satisfaction, List Zoom meetings client feedback, Get zoom meetings client feedback and List the client versions. For rooms they are Get issues of Zoom Rooms and Get top 25 Zoom Rooms with issues. The classic-scopes reference of the partner-built Zoom plugin for Claude groups these seven under the classic OAuth scope `dashboard_home:read:admin`.